An explicit prohibition in the contract, or a confirmed opt-out, resolves the case where a vendor's terms allow training on customer data by default while the customer's AI policy forbids it. This mismatch appears among the common conflicts that Claude looks for during the AI policy consistency check, a step of the `/vendor-ai-review` skill. That skill belongs to the ai-governance-legal plugin in the anthropics/claude-for-legal repository and compares vendor terms with a team's governance positions.